# Worked example: a bench scientist dictates a tangled problem

Priya is a bench scientist working through the Claude Academy course AI Fluency for Scientists (beta). Early in the course she followed its advice to prepare before giving an AI her work: she planned how she would collaborate with it and set rules for what data she was comfortable sharing. Those rules come back into play at the lesson "Try speaking out loud."

**Picking the topic.** The exercise asks for a recent work problem that the learner's sharing rules allow them to discuss. Priya checks her rules and settles on an assay whose results have been inconsistent for weeks. She does not outline what to say, because the exercise calls for unplanned speech.

**Opening the message.** With dictation running in her course chat, she says the line that the lesson suggests:

> I want to talk through a problem I've been having. Play back what you're hearing, and give me a suggestion for the best way to move forward.

**Two timed minutes.** She sets a timer and talks until it goes off. She explains why the assay matters to her project, lists the changes she has tried, backtracks when she remembers another one, and admits her worry that she is missing something obvious. None of it gets cleaned up before sending.

**Checking the reply.** The request for a playback gives Priya something to compare with what she meant. The lesson warns that spoken input is messier than typed input, so she reads Claude's account of her problem against her own understanding before weighing the suggested next step.